**Why does a deleted agent memory have a version ID in the Claude compliance log? There's nothing left to version.**

The deletion itself produces a version, called the deletion tombstone. When an agent memory document is deleted, the Claude Compliance API's `GET /v1/compliance/activities` returns a `platform_memory_deleted` activity (a `PlatformMemoryDeleted` object). Its `memory_version_id`, such as `"memver_01HX..."`, is the tagged ID of that tombstone and links the event to the memory's version history. The field is optional and nullable. The activity also gives you `memory_id` for the deleted memory and `memory_store_id` for its store, both required, plus an optional `workspace_id`.